**Does `failed` mean my Managed Agents output just wasn't good enough?**

My outcome evaluation came back `failed`. I read that as a low score and planned to allow more iterations. Will that help?

**Answer:** That value signals a different problem. In Claude Managed Agents (beta), the grader checks deliverables against the rubric you supplied with the outcome, and `span.outcome_evaluation_end` reports `failed` when the rubric doesn't apply to those deliverables. One example is an outcome description and a rubric that contradict each other. The session then transitions to `idle`. The result that sends the agent into another iteration is `needs_revision`. Before defining a new outcome, compare your description with your rubric and check that they ask for the same thing.